Every quarter, a developer at a bike-share operator pastes a fresh secret into the settings of an Azure service that asks Claude to summarize mechanics' repair notes. She would prefer that the service prove who it is with the identity Azure already gives it.

Workload Identity Federation (WIF) on Claude Platform does this. The Azure workload obtains a JSON Web Token (JWT) issued by Microsoft Entra ID and presents it to Anthropic:

```
POST /v1/oauth/token
```

In return it receives a short-lived Anthropic access token of the form `sk-ant-oat01-...`, and it calls the Claude API with that token. The Entra JWT is what gets exchanged, and the Anthropic token is what goes on requests to Claude. The exchange depends on prior setup: an audience app registration in the Entra tenant, plus a registered issuer, service account and federation rule in the Anthropic organization.